Hoping to stop the constant recalculating while Claude for M365 rebuilt his pricing formulas, Kwame opened Calculation Options on Excel's Formulas tab and picked Automatic except for Data Tables. It sounded like a gentle pause. Excel kept recalculating after every edit anyway.

That setting skips data tables and nothing else. Ordinary formulas still recalculate after each change, so it does not pause calculation for a large formula rewrite. The option Kwame needs is Calculation Options, Manual. With Manual on, Claude for M365 writes the formulas without a recalculation after each one. Kwame then presses F9 when Claude is done, since results stay out of date until he does, asks Claude to verify the formulas, and switches back to Automatic.